`claude_plugin_enabled` and `claude_plugin_disabled` are activity types in Anthropic's Compliance API, returned by `GET /v1/compliance/activities`. The first records that a user enabled a plugin for their own account, and the second records that a user disabled one. Both define `plugin_id`, `plugin_name` and `marketplace_id`, where `marketplace_id` identifies the marketplace the plugin was installed from. All three fields are optional and can be null.